**Q: I see Lawvable listed twice among the Legal Builder Hub's default registries. I assume those are two separate repositories and not a duplicate entry?**

Correct, they are two distinct GitHub repositories. The Legal Builder Hub plugin, in Anthropic's claude-for-legal repository, has three default watched registries of community skills, and Lawvable supplies two of them. The first, awesome-legal-skills, is described as a curated list of AI agent skills for legal work and lives at `github.com/lawvable/awesome-legal-skills`. The second, agent-skills, is described as a curated collection of agent skills for legal work and lives at `github.com/lawvable/agent-skills`. The remaining default registry, lpm-skills, covers legal project management and comes from Scott Margetts / LegalOps Consulting.